A freelance developer named Hana wants Claude to check room availability for a small hotel client. She isn't sure what happens between Claude wanting the data and Claude answering with it.

What she needs is the basic round trip of tool use with the Messages API. It has three steps:

1. Claude calls a tool that Hana defined.
2. Hana's own code runs that tool.
3. The result goes back to Claude.

The Claude Academy course "Tool use with the Messages API" takes this loop as already working and doesn't explain it. Since Hana hasn't written it by hand yet, Claude Platform 101 comes first for her. Once her availability check completes the round trip, the tool use course covers reliability, responsiveness, and cost.